**Q: A colleague told me the Within plugin just gives Claude general advice about how companies usually operate. Is that accurate?**

No, the stated aim is the opposite. According to its Claude marketplace listing, the Within plugin is meant to "ground answers in how your business actually runs — not generic guesses." Grounding here means basing a response on an organization's own information instead of on assumptions about typical companies. The listing ties this goal to the plugin's connection with your Within workspace, through which you can query your organization's processes and explore a knowledge graph that links those processes to systems and teams. The grounding claim is the listing's own description of what the plugin is for.